**Q: I saw that an elapsed-time clock cut average time 14% on Anthropic's physics problems. Can I expect most problems to finish that much faster?**

No, that average comes from one outlier. On Anthropic's internal set of 70 research-level physics problems, a single Claude Opus 5.5 agent at `medium` effort on the Claude API was given a "time matters" sentence and a clock such as `[elapsed 252s]`. Its average time fell 14%, but the whole drop traces to a single problem, on which the agent without the changes ran code for about half an hour per attempt. Remove that problem and average time is about the same either way. The typical (median) problem took 7% less time.